**Three points up, same number of tool calls. Do I care why?**

*Honestly, a gain is a gain. My edit was meant to make our Claude agent call its search tool more often. The call rate is identical to last round, yet the eval score rose. Can I move on to the next idea?*

Not yet. The engagement rate, meaning how often the mechanism your change targeted fired, didn't budge, so your edit probably isn't what moved the score. The likelier explanations are noise or an artifact of the harness, the code that runs the eval. In a hill-climbing loop, work out which of the two it is before layering another change on this one.